**Q: So I've downloaded a public GEO dataset, made the samplesheet, and the script handed me a `nextflow run` command. Anything I'm supposed to check before I launch it?**

A: Three things. The GEO/SRA acquisition guide in the nextflow-development skill of Anthropic's bio-research plugin places a decision point after `sra_geo_fetch.py samplesheet` shows its suggested nf-core command. The questions to review and confirm are:

1. Is the suggested pipeline correct?
2. Is the genome reference correct for your organism?
3. Do you need additional pipeline options?

Once those are settled, the work returns to the skill's main workflow, described in its SKILL.md file, at Step 1: Environment Check. Pipeline execution proceeds from there.